A page size of 20 is what the Claude API uses when a caller lists an RBAC Role's permissions without choosing one. Any size from 1 to 1000 can be requested instead, and the setting that controls it is the optional `limit` query parameter of the List RBAC Role Permissions endpoint. The largest allowed page looks like this:

```
GET /v1/organizations/rbac_roles/{rbac_role_id}/permissions?limit=1000
```

The endpoint is in beta and, as part of the RBAC Roles API, serves Claude Enterprise organizations only.